**Do I give Anthropic my observability endpoint so that it can push traces?**

*Looking for the setting where I paste our collector URL for Claude tracing. Can't find it.*

With OpenTelemetry tracing in the Anthropic SDK, the destination is configured in your own application. The SDK emits its spans inside your application, and your application's OpenTelemetry exporter, the component that forwards spans to a destination, sends them on to your observability platform. To point spans at your platform, use an OTLP exporter that targets it. While testing, a console exporter prints the spans locally, so you can check them before any observability platform is connected. The path is always the same: the SDK creates the span in your app, and your exporter delivers it.